**Sign in to Claude for Government Web…** is the button in Claude Desktop's import dialog that authorizes the import from the web app. Click it, then click **Sign in** in the dialog that opens. Claude Desktop shows a one-time code, which expires after a few minutes, and opens a tab in your default browser. Enter the code in that tab and approve the request, using your work account if you are asked to sign in. Then return to Claude Desktop.